`unknown`, as a `permission` value from the List Connector RBAC Roles endpoint, says that the endpoint did not determine the role's access to the Connector. It has two causes: the role holds more permissions than this endpoint reads, or the role was no longer found when its permissions were read. Do not interpret `unknown` as `blocked`. The endpoint is in the Claude Connectors API, a beta for Claude Enterprise organizations only.